**Q: Do the custom-tool and server-tool URL filters in `anthropic_beta_agents` share the same options?**

Yes. Under `items.tools.agent_toolset_20260401.configs.web_fetch.url_sources` in the Anthropic Terraform provider's `anthropic_beta_agents` data source, both filters have the same four read-only attributes: `all`, `except`, `none` and `only`. The two filters are `client_tool_results`, which covers custom tools' results, and `server_tool_results`, which covers results of the `web_search` and `web_fetch` tools. Each says which results contribute URLs that may be fetched. For `client_tool_results`, `all` and `none` have no nested fields, while `except` and `only` each hold a `tools` list.